An IT administrator, Halima, wants to stop Claude Code from calling any tool that comes from an MCP (Model Context Protocol) server on a group of training laptops. She started listing the tools one by one, but the list goes stale whenever someone adds a server.

Claude Code's `permissions.deny` rules accept glob patterns in tool names, so a single entry replaces her list. The pattern `"mcp__*"` denies every MCP tool:

```json
{
  "permissions": {
    "deny": ["mcp__*"]
  }
}
```

The broader pattern `"*"` denies every tool. Halima can put either one in managed settings, since `permissions.deny` is valid in any settings file.

One tool gets special treatment. Claude Code ignores a deny rule for the `EndConversation` tool as long as any other tool is still available to Claude, so naming it in the list has no effect while other tools remain.